Withdrawing a tool from an Anthropic Python SDK tool runner takes effect at once. If the message being handled already contains a call to that tool, the call is answered with the "not found" error result that an unknown tool would get. The withdrawal is reversible: hand the tool to `add_tools()` once more. Server tools differ because the API runs them, so withdrawing one does no more than inform the model. The method is `runner.remove_tools()`, which takes tool objects or names and needs `betas=["inline-tools-2026-09-15"]`, a beta.